**Verifying the discount on a refusal retry**

*My finance lead wants proof that our manual retries after a Claude refusal are getting the fallback credit discount. What field do I log?*

Log `usage.fallback_credit` from the retry's response. Fallback credit is a Messages API beta (`fallback-credit-2026-07-01`): a refusal returns a token, and a retry on another model that sends it pays the cache read price for what the first model read from its cache. A status of `redeemed` means the credited tokens moved out of `cache_creation_input_tokens` and into `cache_read_input_tokens`. With 100,000 credited tokens, the usage can look like this:

```json
{
  "usage": {
    "input_tokens": 32,
    "cache_creation_input_tokens": 0,
    "cache_read_input_tokens": 100000,
    "output_tokens": 264,
    "fallback_credit": { "status": { "type": "redeemed" } }
  }
}
```